# Choosing a certificate option for a Claude Enterprise MCP tunnel

An MCP tunnel lets you add MCP servers from your network to claude.ai as connectors. It requires the Enterprise plan and access that you request from your Anthropic account team. The tunnel stack's proxy (`mcp-proxy`) needs a server certificate from a certificate authority (CA) that the tunnel trusts. The Helm chart offers three ways to supply one, and each has its own key in the `certificates` block of `values.yaml`. Take the first that fits.

| Option | Key and value | Use when |
| --- | --- | --- |
| Your own server certificate | `serverCertSecret: tunnel-tls` | The CA key must stay out of the deployment |
| Your own CA | `caSecret: tunnel-ca` | The deployment can't have a setup token or reach `api.anthropic.com` |
| Setup token | `setupTokenSecret: tunnel-setup` | Neither of the others fits |

**Your own server certificate** puts renewal in your hands. No setup component and no renewal job run, so you renew the certificate yourself before it expires. Installs that use `kubectl apply` or Kustomize need this option.

**Your own CA** places the CA key in the deployment, where anyone with read access to the namespace's Secrets can see it. On Docker Compose, the same holds for `data/`. Create a CA for this one tunnel and never deploy your company CA.

**Setup token** lets the setup component create the CA and add it through the tunnel certificate API, which is in beta. The component runs first during install and writes its CA and the server certificate to the `mcp-tunnel` Secret, so readers of the namespace's Secrets can read that key too.

If you pick either of the first two options and the tunnel already has a setup token, revoke the token and check the tunnel's CAs before continuing. Whichever option you choose, Anthropic's chart steps produce a reference deployment, and fitting it to your organization's security requirements is your job.